**Customer use** is a Verification Portal choice for a company that wants to offer Enterprise Frontier Safeguards (EFS) to its customers on Claude Platform. The company picks it when the portal asks, before accepting the terms, if the **Enterprise Frontier Safeguards** card under **Programs** doesn't mention its customers. The company can't switch back by itself. When the portal doesn't present the choice, the company stops and asks its account team.